# How to run a first script with the Python Agent SDK

The Python Agent SDK lets a Python program interact with Claude Code. These steps go from an empty folder to a script that sends one task and prints what comes back.

**1. Create a virtual environment and install the package.** The package is named `claude-agent-sdk`.

```bash
python3 -m venv .venv
source .venv/bin/activate
pip install claude-agent-sdk
```

Do not skip the first two lines. Recent Debian, Ubuntu, and Homebrew Python installs reject `pip install` against system Python with `error: externally-managed-environment`.

**2. Pick an entry point.** The SDK has two. The `query()` function is made for one-off tasks, and the `ClaudeSDKClient` class is made for continuous conversations. A script that sends a single request fits `query()`.

**3. Write the script.** Code built on `async for` or `async with` needs a coroutine around it, so place the body in `async def main()` and start it with `asyncio.run(main())`.

```python
import asyncio
from claude_agent_sdk import query, ClaudeAgentOptions


async def main():
    options = ClaudeAgentOptions(
        system_prompt="You are an expert Python developer",
        permission_mode="acceptEdits",
    )

    async for message in query(prompt="Create a Python web server", options=options):
        print(message)


asyncio.run(main())
```

**4. Read the call.** `ClaudeAgentOptions` is the configuration object, and here it carries a system prompt and a permission mode. Both `prompt=` and `options=` are written out by name because the signature of `query()` opens with a bare `*`, which makes every argument keyword-only. The result is an `AsyncIterator[Message]`, so the loop receives each message of the conversation as it arrives and prints it.